Fast mode became available for Claude Opus 5.5 (`claude-opus-5-5`) on September 22, 2026, the same day the model launched. Two conditions came with the announcement. The feature's status was research preview, and the platform named for it was the Claude API, which was one of five platforms that offered Claude Opus 5.5 itself.